**Are Message Threads on the Claude API permanent once started? I was going to treat one as long-term storage for a conversation.**

Don't count on permanence. A thread can be ended, and there are rules for how long a thread lasts, so learn what ends one and what its lifetime is before you design around it.

Message Threads are used through the `thread` field, which has rules of its own, and they involve replay. Three more points belong in your review. Some features are unsupported with threads, so compare that list with what your app uses. Threads have their own availability, and they have their own data retention terms. Check each of these for threads specifically.